The admin of a fitness-coaching app moved offices over the weekend, and on Monday the Claude Console blocks the new network. The organization uses IP allowlisting (beta), and the checkbox **Allow admins to access this settings page from any IP address** was selected earlier, so the admin can repair the list on the spot.

In a browser, the admin opens the Claude Console and clicks **Open IP allowlist**, or goes straight to the Security page. Clicking **Add it** adds the current address; turning off the allowlist is the alternative. The admin then clicks **Save** and confirms. Access can take up to 15 minutes to return.

Claude Enterprise works the same way for owners and primary owners, with the checkbox **Allow owners to access this settings page from any IP address** and the **Organization and access** page in claude.ai.